**Q: We found four ways to cut our Claude API bill. I'd love to bundle them into one big change and be done. Any reason not to?**

Attribution is the reason. The `/claude-api cost-optimize` workflow delivers one diff per lever (a lever being a single cost-reduction technique), so that a change in cost per task or pass rate can be traced to the lever that caused it. With four changes in one diff, you couldn't tell which one saved money or which one hurt quality.

Number the diffs in the order they get applied. Free wins, which lower spend without lowering output quality, come first. Effort and budget changes follow, and model choice goes last.